**State stays intact when Terraform loses sight of federation resources**

Federation resources, service accounts and workspace service accounts aren't dropped from state when the Anthropic Terraform provider's credential lacks `org:admin` access on the Claude API. Terraform has no way to determine if they still exist, so plan, apply and destroy all halt with a message such as "Cannot tell whether the resource exists". To continue, supply an `org:admin` credential to the managing provider block and rerun. The user or service account behind that credential must hold the admin organization role.